A finance analyst splits a day's artifact counts by team, adds up the team rows and gets a number larger than the company total. He assumes his spreadsheet has a bug.

The overlap comes from how Get Artifact Activity, the beta Claude API endpoint `GET /v1/organizations/analytics/artifacts`, handles grouping. Its `group_by[]` parameter accepts `product`, `user_id` and/or `rbac_group_id`, with at most 100 entries. Grouping by `rbac_group_id` attributes a user to every RBAC (role-based access control) group they held at any point during the requested UTC day. The grouped rows are therefore not an exclusive partition: someone in two groups, or someone who moved between groups that day, counts toward both. He should read each group's rows separately and take company totals from a request without `group_by[]`.

```bash
curl -G https://api.anthropic.com/v1/organizations/analytics/artifacts \
    -H "Authorization: Bearer $ANTHROPIC_API_KEY" \
    -d 'date=2026-09-01' \
    -d 'group_by[]=rbac_group_id'
```